**I'm new to Claude Code plugins. I was told the first step is always a big `plugin.json` with lots of required fields. What's the minimum?**

The minimum is smaller than you were told: Claude Code loads a plugin that has no manifest at all. The manifest is the `plugin.json` file inside the plugin's `.claude-plugin/` directory. It holds the plugin's metadata, along with the `userConfig` values that Claude Code prompts the user for.

If you do create the file, `name` is the only field it requires, so this is enough for `.claude-plugin/plugin.json`:

```json
{
  "name": "my-plugin"
}
```

Add more fields when you need them, for instance `userConfig` when Claude Code should ask the user for values.